"Where can I see the status of the thing that connects Claude to our donor database?" a developer at a charity asks in the team chat. Fundraisers have reported that their lookup tools in Claude stopped working, and the developer wants to check for a missing certificate.

The connection is an MCP tunnel, and in Claude Enterprise each tunnel has its own page in claude.ai. Someone with the Owner or Primary Owner role opens that page from **Organization settings > Tunnels**, at https://claude.ai/admin-settings/tunnels. So the developer asks one of the charity's Owners to open it and report what it shows. **Needs certificate** means Claude is sending the tunnel no requests. A **Beta** badge, a **Beta token**, or a missing **Connect tokens** section marks a research preview tunnel, for which the troubleshooting steps apply only on release 3.0.0 or later.